**Worked example: opening a Hide My Email account on a laptop**

Mara created her Claude account with Apple's Hide My Email feature and is logged in to Claude for iOS. She now wants the same account in her laptop's browser. A Claude account works across devices as long as the same email address is used at login, so her first task is to find out which address her account has.

**Finding the address.** In Claude for iOS, she opens the side menu, taps the gear or her initials at the bottom, and reads the email address under Settings. It ends in @privaterelay.appleid.com, and that is the address she needs to log in with.

**Requesting the link.** At claude.ai on the laptop, she enters the @privaterelay.appleid.com address and clicks "Continue with email." The same button serves on Claude Desktop and Claude Mobile. Claude sends a secure login link to the relay address, and Apple forwards it to the inbox set in her Hide My Email settings. Had nothing shown up, she would have confirmed that forwarding is on and that it points to an inbox she can open.

**Finishing the login.** Mara happens to read the forwarded email on her phone and taps "Sign in with Claude.ai." Because the laptop requested the email and the phone opened it, the link generates a verification code. She types that code on the laptop, the device where the request began, and is logged in. If she had clicked the link on the laptop itself, she would have been redirected straight into her account with no code.